**Verification checklist: an async test runner for a Claude Code project**

Use this list to confirm a hook that runs `npm test` in the background after Claude changes files. An async hook is a command hook that Claude Code runs without making Claude wait.

**The file**
- The script lives at `.claude/hooks/run-tests-async.sh` in the project.
- It has been made executable with `chmod +x`.

**The registration**
- The project root's `.claude/settings.json` lists it under `PostToolUse` with this entry:

```json
{
  "matcher": "Write|Edit",
  "hooks": [
    {
      "type": "command",
      "command": "${CLAUDE_PROJECT_DIR}/.claude/hooks/run-tests-async.sh",
      "args": [],
      "async": true
    }
  ]
}
```

**The input handling**
- Hook input comes from stdin, the edited path is extracted with `jq`, and files that aren't `.ts` or `.js` cause an early exit 0:

```bash
INPUT=$(cat)
FILE_PATH=$(echo "$INPUT" | jq -r '.tool_input.file_path // empty')
if [[ "$FILE_PATH" != *.ts && "$FILE_PATH" != *.js ]]; then
  exit 0
fi
```

**The report**
- After `npm test` runs, the pass or fail message is stored in `MSG` and sent as `additionalContext`:

```bash
jq -nc --arg msg "$MSG" '{hookSpecificOutput: {hookEventName: "PostToolUse", additionalContext: $msg}}'
```

- Nobody expects that message in the terminal. Claude Code hands it to Claude on the next conversation turn, and users don't see it.

**The expectations**
- The script makes no attempt to stop Claude through `decision`, `permissionDecision`, or `continue`. Those fields do nothing in an async hook because the write or edit has already happened.